**Deciding whether prompt edits reach production**

A ski resort generates its snow bulletins with an agent, and the developer is about to declare the deployment that runs it. Every change to an agent publishes a new version, so the question is whether the deployment should move along.

In the Anthropic Terraform provider, the `agent` argument of `anthropic_beta_deployment` names the agent and, optionally, its version. Referencing the agent's `version` attribute links the two:

```hcl
resource "anthropic_beta_deployment" "bulletin" {
  # other arguments omitted
  agent = {
    agent = {
      id      = anthropic_beta_agent.forecaster.id
      version = anthropic_beta_agent.forecaster.version
    }
  }
}
```

With this form, the apply that changes the forecaster also moves the deployment to the new version. If `version` is omitted, the deployment remains on the version it has when the agent gets a new one. A session differs here: one that names only the agent's ID uses the latest version.